A product that literally matches every element of an independent patent claim should prompt its team to stop and bring in patent counsel. From there the usual paths are designing around the claim, taking a license, challenging validity by IPR or PGR (inter partes review or post-grant review), obtaining a formal freedom-to-operate opinion, or in rare cases proceeding at risk. Picking among them is a business decision that counsel informs. This guidance comes from the `fto-triage` skill in the ip-legal plugin of Anthropic's claude-for-legal repository.